**So my conversation has lots of thinking blocks from earlier turns, and I assumed reasoning would behave the same on whichever model picks up after a refusal. Will it?**

Not necessarily. With server-side fallback (beta on the Claude API), the fallback model answers without any preserved thinking blocks that it can't read.

One pairing changes more. If a Claude Sonnet 5.5 request uses the thinking type `between_tools` and falls back to Claude Sonnet 5, that attempt runs with this setting and returns no thinking text:

```json
{"thinking": {"type": "disabled"}}
```

An entry can't be used to request that type either, because `thinking` on a `fallbacks` entry can't have the type `between_tools`. Don't write parsing code that requires thinking text after a fallback.